Step 1b of the tres-report-create skill, in the TRES Finance plugin for Claude Code, is an eight-step procedure for a report missing from the skill's tables:

1. Get `exportType`, `entitiesType` and `llmDescription` from `availableReportTypes`.
2. Pick the trigger query.
3. Run `introspect(<query>)` for exact argument names and types.
4. Optionally run `build_query(<query>)` for a template.
5. Run `validate_query` before executing.
6. Trigger with the four export parameters, adding timestamps only if the query exposes them.
7. Poll, and re-trigger after fixing any error.
8. On `DONE`, return the link and record the working recipe.